Picture this sequence: your job reads a Claude Tag Bundle's write access list, an admin then adds `acme/web` to that list in claude.ai, and your job sends back the list based on what it read. `acme/web` is gone afterward, since it wasn't among the entries sent. The cause is the Bundle repositories update of the Claude Tag API, a Claude Enterprise-only beta, which removes any GitHub repository absent from a list included in the request.